**Worked Example: Preparing for Class with Law Student**

The Claude marketplace listing for the Law Student plugin says that it drills Socratically, briefs cases, builds outlines, plans the study schedule, grades IRAC (issue, rule, application, conclusion) practice and runs jurisdiction-tuned bar prep sessions, all "without ever writing it for you." This example follows one student through three of its skills.

The student begins with cold-start-interview, the plugin's about-you interview and materials intake. She names her classes and her bar jurisdiction. For learning style, the options are drill-me and explain-to-me, and she picks drill-me. The intake also covers syllabi, papers, past outlines, graded essays, old exams and MBE (Multistate Bar Examination) sets.

Next she pastes an assigned case. Pasting a case is one of the intended cues for the case-brief skill, along with saying "case brief", "brief [case]" or "what's the holding in". The skill produces briefs in the format that a student prefers, but in drill-me mode it makes her state the holding, meaning the court's decision, first.

Because her professor may cold-call her, asking her to answer questions in class, she then turns to cold-call-prep. That skill predicts the professor's likely questions and drills her on them Socratically. Wherever her answers are shaky, it flags the spot, which tells her what to re-read before class.